A backend developer put his API key in the project's settings file, yet the command-line tool still says he isn't signed in.

In the OpenShell quickstart for Claude Managed Agents, the host check runs `ant auth status`, which should show a login. The `ant` CLI does not read `.env`, so a key placed in that file does not sign the CLI in. There are two ways to fix a missing login. He can log in:

```sh
ant auth login
```

Or he can export `ANTHROPIC_API_KEY` in his shell. After either one, running `ant auth status` again confirms whether the CLI now shows a login. The `.env` file has a different role in this quickstart: it holds `ANTHROPIC_ENVIRONMENT_KEY`, the key for the self-hosted environment.